How many browser actions does Claude get from one declaration? The default count is 27, and four more become available once you enable the optional members. Among the defaults are `navigate`, `read_page`, `left_click`, and `screenshot`, and each such action is called a member tool. All of them arrive through a single entry in a Claude Messages API request's `tools` array, the one for the browser use tool:

```json
{"type": "browser_toolset_20260801"}
```